**Q: I put one route's hostname in the SAN field of the server cert for our Claude Enterprise MCP tunnel. Now we're adding a second route. Is the cert still okay?**

It no longer meets the requirement once the second route exists. For a server certificate that you issue for an MCP tunnel in Claude Enterprise, the Subject Alternative Name (SAN) must take one of two forms. One is a DNS name for each route's hostname, so two routes need two names. The other is the wildcard `*.<your-tunnel-domain>`, which covers all routes. Reissue the certificate with both hostnames or with the wildcard, signed directly by a certificate authority that is active on the tunnel.